EFS, short for Enterprise Frontier Safeguards, offers an organization on Claude Platform two capabilities: supplying its own storage and performing its own safety review. Customer-owned storage doesn't shut Anthropic's systems out of the bucket. They write the organization's Sealed Safety Data there and then read it back, because automated safety monitoring, the machine check of prompts and responses for misuse, runs on that data.